# How to Tie Out an Account with the roll-forward Skill

The roll-forward skill ships in the month-end-closer agent plugin of Anthropic's anthropics/financial-services repository on GitHub. Use it when preparing a month-end close package or supporting an audit. A roll-forward is a schedule that runs from an account's beginning balance, through the period's activity, to its ending balance. To "tie" a line means to match it to the record that supports it. The steps below follow what the skill instructs Claude to do.

1. **Start from the scope.** Claude is given an account or account group, an entity and a period, and builds a schedule linking the beginning balance to the ending balance.

2. **Tie the beginning balance.** Two kinds of support are accepted: the prior-period close package, or the general ledger (GL) balance at the prior-period end date.

3. **Tie every activity line.** Each one is backed by a GL query built from three parts: the account, a date range and a journal-source filter. The query runs through the internal-gl MCP, the connection the skill names for reaching the GL, and Claude is told to cite it.

4. **Tie the ending balance.** The support here is the GL balance at the period-end date.

5. **Deliver the table and the check.** The table carries a "ties to" column that names the GL query or document behind each line. Alongside it comes a foot check, which tests whether the lines add up to the ending balance. The check reports pass or fail and states the unexplained delta if one exists.